An agent or app builder lets end customers write instructions for agents of their own, and what they get back is whatever those agents produce. Claude Platform places this type of product in the promptable class. Promptable and non-promptable are the platform's two classifications for offerings, and what end customers can do decides which one applies. In a typical builder, the end customer is the author of the agent's instructions.